Up to an hour can pass between redeploying a Claude apps gateway with an edited policy and a connected developer's Claude Code client showing the change. The delay exists because Claude Code fetches new policy contents at its next managed-settings poll. If a change still hasn't appeared in a running session after that, it may be one of those that apply only at the next launch. For Claude Desktop, the timing differs, as that app updates on its own schedule.